A failed marketplace clone is silent in Claude Desktop on 3P. When Claude Code managed settings install a plugin and Claude Code can't clone its marketplace, the session continues without the plugin and its hooks, and nothing in the conversation says so. A git server that never answers delays the first message by about two minutes, or less if `CLAUDE_CODE_SYNC_PLUGIN_INSTALL_TIMEOUT_MS` is set. Any hook that has to run even when the clone fails, or that users must not be able to change, belongs under the managed settings' `hooks` key.